The keyless Console sign-in, which logs Claude Code v2.1.242 or later in to the Claude Console without an API key, is hidden in several cases, including these:

- Claude Code runs against a cloud provider, such as Amazon Bedrock, Google Cloud's Agent Platform, Microsoft Foundry, or Claude Platform on AWS.
- Any settings file sets `forceLoginOrgUUID`, or sets `forceLoginMethod` to `"claudeai"`.
- A managed settings source on the machine (the managed settings file, an MDM profile, or the cached server-managed settings) exists, Claude Code can't read it, and no other managed source supplies a policy.